A network administrator once added a few firewall rules that blocked the Sentry hosts, and that was how her organization kept Claude Desktop from reporting crashes. She is now planning an update and wonders whether the rules still do the job.

They don't. As a breaking change for third-party (3P) deployments, Claude Desktop v18.19841.1 (2026-12-01) sent crash and error reports to claude.ai instead of Sentry, so blocking the Sentry hosts no longer stops them. To stop the reports, she sets `disableEssentialTelemetry` to `true`.

An organization that wants the opposite, and means to keep the reports flowing, allows `claude.ai` on its network. The Sentry hosts can be removed once every device has updated.